**Is there something in the Claude marketplace that helps plan a vacation day by day?**

Yes. TravExp is a plugin in the Claude marketplace, listed at claude.com/marketplace/plugins/travexp, and its purpose is to create rich, interactive travel itineraries directly in Claude. The planning happens inside Claude itself. According to the TravExp listing, each itinerary is tailored to three things: your preferences, your destination and the time of year. So the plan is meant to reflect what you like, where you are going and the season in which you travel. The listing page has an "Add to Claude" link for adding the plugin.